`narrative.md`, the summary file of the `/claude-api hillclimb` eval loop, is overwritten wholesale once each round has been scored. It works as a snapshot of the story so far and is not an append-only log. The layout stays the same on every rewrite: the current status table, with one row per round, comes first, and the summary paragraph follows beneath it.